To have Claude Desktop open with the cloud provider for all users again after a move to Claude Enterprise, put the previous configuration back, without forgetting the managed settings of Claude Code. A fleet where each user could pick between the two setups needs an additional change in the policy or profile, which gives `disableDeploymentModeChooser` the value `true` and `deploymentMode` the value `3p`. Together these steps make up the rollback of the migration.